For a quarterly review, a manager at a real-estate listing assistant asks what share of Claude requests are tagged to a brokerage. The developer queries three months of usage. The first attempt times out, and the second shows poor coverage because tagging began only last week.

The tags are user profile IDs, `uprof_` values that attribute requests to end customers. On the Claude API and Claude Models on Google Cloud (Anthropic managed), the usage endpoint of the Usage and Cost Analytics API (beta) measures them. A long range can time out, and it also counts traffic from before the IDs were sent.

The better query uses a short, recent range, such as one day, with `group_by[]=user_profile_id`, `limit=1000`, and no `time_bucket_width`. Data typically appears within 4 hours and can take up to 24 hours, so the latest hours may still be incomplete.